Changing one setting of an OpenTelemetry export target in the Claude API doesn't require resending the whole configuration, since anything omitted stays as stored. Registered headers don't follow that rule when the endpoint gets a new hostname or port: that change removes them. An update also can't be empty, so one or more of `display_name`, `endpoint_url`, `headers`, `state`, `traces` or `workspaces` must be present. These are the partial-update rules of the Update a Telemetry Destination endpoint.